Four platforms let you run, review, and monitor Claude agent sessions: Claude Models on Google Cloud (Anthropic managed), Claude Platform on AWS, Amazon Bedrock, and the Claude API. On all four, the availability is beta. The product behind these sessions is Claude Managed Agents, and the beta header that identifies it carries the value `managed-agents-2026-04-01`.